**The re-ranking prompt**

A re-ranking prompt is the prompt that asks Claude to reorder search results after a hybrid (vector plus BM25) search. In the Claude Academy course "Claude with Amazon Bedrock", it is designed to be clear and specific. It gives Claude the user's question and all the documents that seem relevant. It then asks for one simple task: return the most relevant documents in order of decreasing relevance.